**Should I just turn on both header and body injection?**

*I'm setting up an API key in a Claude Managed Agents vault, and honestly, enabling both locations seems like the way to avoid surprises. Is there any downside?*

There is one: it widens the exposure. `injection_location` on an `environment_variable` credential picks where the real secret replaces the sandbox's placeholder in outbound requests. Request bodies are often assembled from content the agent is working with, which makes the body the broader exposure surface.

Most services read an API key from a request header, so the narrower configuration usually fits. When creating the credential, send:

```json
"injection_location": { "header": true }
```

On create, the omitted `body` field defaults to `false`. Enable body substitution when the service reads the key from a form or JSON field.